**`strict: true`, `input_examples` and smaller enums: matching fix to symptom**

`strict: true`, `input_examples` and a reduced enum are the Claude API remedies for tool inputs that don't fit the schema.

| Symptom | Fix |
| --- | --- |
| Wrong parameter types | `strict: true` or `input_examples` |
| Parameter missing from the schema | `strict: true` |
| Value outside the enum | Shrink the enum, or add `input_examples` showing valid choices |

`strict: true` is an option only when the tool's schema falls within the supported subset.